**Passing a variable to an MCP server in Claude Desktop**

When the variable is meant for an MCP server, not for a local Claude Code session in general, the Code tab's saved local environments aren't the place to enter it. If the server comes from `claude_desktop_config.json`, close Claude Desktop by quitting it first. Add the variable to the `env` block belonging to that server, and launch Desktop again once the edit is made.